**Q: I'm new to pitch book work. Does Anthropic's Investment Banking plugin have anything that makes a quick one-slide company profile?**

Yes. The Investment Banking plugin in Anthropic's GitHub repository anthropics/financial-services includes the `/one-pager [company]` command. It creates a professional one-page company strip profile, a single-slide summary of a company meant for pitch books and deal materials, using a branded PowerPoint template. The argument is a company name or a ticker, so either form identifies the company. If you run `/one-pager` with no argument, the command has Claude ask "What company would you like to profile?" to find out which company you mean.